**The developer who became a screenshot courier**

Claude is rebuilding the seat-selection screen for a small theatre's box office. After every change the developer opens the page, clicks a few seats and describes the outcome back to the agent. That was tolerable for short tasks. Now the task runs for hours and she cannot relay every result.

As autonomous tasks grow longer, Claude needs to verify correctness without continuous human feedback, so the agent should be given verification tools. For UI work, Anthropic's guidance for current Claude models, including Claude 4.6 and later models and Claude Haiku 4.5, names three helpful options:

- the computer use tool
- the browser use tool
- a browser automation MCP server

With one of these supplied, the agent has a way to check the seat map itself, and the developer's prompt can ask it to do so after each change.